Yuki builds an internal reporting tool for a school district and loses her train of thought dozens of times a day. She edits a file, jumps to the terminal to run tests, goes back to fix something, then returns to stage and commit, and now and then she stops to sort out a package.

Claude Code can take over these routine development tasks. It can stage and commit changes to git, run tests and manage dependencies, so Yuki doesn't have to switch between her editor and terminal for them. She asks in plain language:

```
> Run the tests
> Stage and commit these changes
```

She can hand off dependency work the same way, by asking Claude to handle it. While Claude does these chores, Yuki keeps her attention on the bigger picture, such as which report the district needs next.